Four workspaces sit in the Console of a sheet-music arranging service, and the owner wants to know which of them can take the protections he plans to offer music publishers without rebuilding anything.

The answer for Enterprise Frontier Safeguards (EFS) on Claude Platform depends on each workspace's kind:

- His Default Workspace is out, because EFS can't be turned on there.
- His oldest workspace is on Legacy zero data retention (Legacy ZDR). EFS can't be turned on for it either, so he creates a new workspace instead.
- A workspace linked to one publisher follows separate rules for linked workspaces.
- His general "publishers" workspace fits none of these cases, so EFS can be turned on in it.

If "publishers" already carries traffic, he gets its customers' user profiles approved and their IDs sent first, because Anthropic can refuse requests without an approved ID once EFS is on.